**Trying a different direction without losing the original conversation (Claude Agent SDK)**

After an agent has analyzed a problem, you may want to explore a second approach while keeping the first conversation intact in case you return to it. The Claude Agent SDK supports this by copying the history of the existing session (its saved prompts, tool calls, tool results and responses) into a new session. Work proceeds in the new one, and the original isn't modified. This operation is called forking the session.